To find out what a Miro board contains, a Claude Code user can have Claude explore it and write a summary, and the skill for that job is `/miro-browse`. When the goal is instead to draw a new diagram or revise an existing one, the matching skill is `/miro-diagram`. Both are custom skills that come with the Miro plugin for Claude Code.